**`thinking`: what the field controls**

In the Claude API, `thinking` is the name of the field that configures thinking, the stable feature that lets Claude reason through a problem before answering. A value placed in this field does not have one fixed meaning, because what it does depends on the Claude model that receives it. Supported models include `claude-fable-5-2`, `claude-opus-5-5`, `claude-sonnet-4-6` and `claude-haiku-4-5-20251001`, among others. Thinking has no separate price under any configuration, and the tokens spent on it are billed as output tokens.